Each time a Claude Code session opens in a project that has an MCP server configured, the server launches on your computer, and it stays up until Claude Code is exited. You don't launch it by hand, because Claude Code has the start command on file and runs it for you. That command got there through `claude mcp add`, which records it in either `~/.claude.json` in your home folder or `.mcp.json` in the project's root folder.